**call-review and prompt-review: comparing the two Synthflow skills**

The Synthflow plugin for Claude works with the Synthflow AI voice-agent platform. It comes with two skills, call-review and prompt-review, along with a docs-search connector. Both skills inspect a voice agent for problems, but they examine different material at different moments.

| | call-review | prompt-review |
|---|---|---|
| Material examined | An agent's recent calls | A voice-agent prompt |
| Timing | After calls have taken place | Before deployment |
| First check | Unresolved outcomes | Contradictions |
| Second check | Repetition | Missing context |
| Third check | Dropout | Tool/action alignment |
| Fourth check | Compliance risks | Escalation gaps |

The call-review skill is an audit of what has already happened. Its input is the set of recent calls belonging to one agent, and the plugin's marketplace listing names four things that it looks for in them: outcomes left unresolved, repetition, dropout and compliance risks.

By contrast, prompt-review is applied to the text written for the agent, ahead of deployment. It checks whether the prompt contradicts itself, whether context is missing, whether the prompt lines up with the tools and actions, and whether there are gaps in escalation.

Each skill therefore covers four named problem types, and the two lists do not overlap. Compliance risks appear on the call-review list, while escalation gaps appear on the prompt-review list. The docs-search connector is listed separately from both and is not counted as one of the plugin's two skills.